Four session retention keys belong to the Limits category of managed configuration in Claude Desktop on 3P, and all four also work with the Admin Console. `chatSessionRetentionDays` is the "Chat retention period", `taskSessionRetentionDays` is the "Task retention period", and `codeSessionRetentionDays` is the "Code retention period". The fourth, `codeSessionRetentionIncludeSshAndWsl`, is labelled "Delete idle SSH and WSL Code sessions". Before version 19.28495.0, `taskSessionRetentionDays` was named `coworkSessionRetentionDays`.